A ceramics teacher is comfortable taking photos of her work but stalls whenever words are needed. She has to write the text under a photo, a script for a short video, and a multi-slide post that explains glazing step by step. Each format seems to call for a different kind of writing.

Social Media & Scheduling - Automations.app, a plugin listed in the Claude marketplace, covers these formats. Its listing states that it writes captions, threads, Reels and Shorts scripts, and carousels. Her tasks line up with that list: the photo text is a caption, the short video needs a Reels or Shorts script, and the multi-slide glazing post is a carousel. A thread, meaning a chain of connected posts, is also on the list if she wants to explain something at greater length.